An engineer at a weather-data service saw the message about a comment that couldn't be loaded on the Security posture page in claude.ai. When he starts to clear an attestation, the confirmation lacks the sentence about unloaded comments that a colleague had described.

He has hit a special case with three conditions. The attestation has the value Accepted risk or Failed, it is on an automatic control, and a note on it says that it is not in effect because the control's check passes.

Here the confirmation does not depend on which refusal message he got. It says that any comment saved with the attestation will be deleted and that clearing cannot be undone. It does not add the sentence about a comment that could not be loaded. For an accepted risk, it says "reason" in place of "comment." Reloading, without clearing, remains his first step.